**Q: What does `modernize-transform` report at the end, and does a broken report build sink the whole run?**

At the end of the code-modernization plugin's `modernize-transform` command, Claude reports the tests passing, the cases executed, the lines of legacy code retired, and where the artifacts are. It then refreshes the plugin's report with this command, where `$system` is the name of the legacy system:

```
python3 "${CLAUDE_PLUGIN_ROOT}/scripts/build_report.py" $system
```

A failure there does not stop the run, because the refresh is a convenience. If the script fails or `python3` is missing, Claude is told to say so in one line and carry on.